Prebuilt self-hosted workers hold one status regardless of model: beta. These Claude Managed Agents workers, which claim and run sessions in sandboxes that you host, are in beta on every model, and the Managed Agents API lists its model support as all models. The supported list includes `claude-opus-5-6`, `claude-sonnet-5-5` and `claude-haiku-5-5`. This holds on the Claude API and on Claude Platform on AWS.